A broken bucket leaves little time to act. The window runs from when each piece of data was sent, and after roughly 1 day Anthropic deletes anything it has not recovered. While the failure continues, none of that data can be written to your bucket. Notify your Anthropic account team the moment you spot the fault. These rules govern customer-owned storage for Enterprise Frontier Safeguards, the beta feature, on Claude Platform on AWS.